**Preventing Claude from treating an unfinished call as done**

If the immediate reply to a slow tool call sounds like an outcome, Claude can conclude that the call has finished. With async tools in the Claude API, on a model that supports them, a short reply such as "Started job 12. The tests are still running." is the recommended style. Actual output waits for late results, the blocks that you send afterward for the same call. Also omit any text that originates outside your control. These rules apply to the call's first running result, the `tool_result` marked `"status": "running"`.